**An annotated event log from a catalog cleanup**

The log below comes from an imagined Claude Managed Agents session (beta) with a budget. The agent cleans product records using dynamic workflow runs, each of which spreads its work over several threads. Run labels are added for reading.

```text
1  run A    workflow_run.status_running
2  run A    workflow_run.status_idle
3  run B    workflow_run.status_idle
4  session  session.status_idle (budget_reached)
   ... nobody raises the budget ...
5  run A    workflow_run.status_ended (timeout_error)
```

*Line 2.* The session hit its budget. Model requests made by a run count toward the session's usage and budget, and at the limit every open run pauses without closing. Each run that wasn't idle yet gets this event.

*Line 3.* Run B's very first status event is an idle. A model request already in flight started the run during the pause, and such a run might never show `status_running` beforehand.

*Between 4 and 5.* Had the budget been raised, lines 1 and 2 could have repeated. A run can pause and resume several times, with its running and idle events alternating. An interrupt sent in this gap would add no second idle line and would end neither run.

*Line 5.* A pause might not stop a run's lifetime (24 hours by default) from passing, so run A timed out. No `status_running` precedes the end, so whatever marked A as paused must clear on this event.

No line shows spending, because run events carry no usage figures. Each of the run's threads reports its own, read here with the Python SDK:

```python
thread = client.beta.sessions.threads.retrieve(thread_id, session_id=session_id)
print(thread.usage)
```